**I'm not a programmer. One of the tabs in the study tool Claude made for me stopped filtering. Do I need to learn to debug?**

You don't need to dig into the code yourself. Go back to the chat and paste the error message if you have one, or describe what you're seeing. For instance, tell Claude that the "Skeletal" tab no longer filters the diagram, or that a particular structure won't highlight. Claude can trace the logic of the tool it built and identify the issue from that report. The same approach applies whenever something breaks in an interactive tool Claude has made for you.